The Claude Cowork Product Guide advises users to "Start with a real task, not a demo." Anthropic acknowledges in the guide that the instinct to test Claude Cowork on something trivial is strong, and it tells readers to resist that instinct. The reason it offers is that a user will learn more from one real task than from five toy ones.